**Read-only Bundle Domains (Claude Tag API, beta)**

A Bundle Domain, one of the domain entries that a Claude Tag Bundle holds, can be read-only. The beta Claude Tag organization API has a dedicated 400 error for that state, distinct from the one for a Bundle that is already full of domains (`domain_limit_exceeded`). To detect the read-only case, compare the error code with `domain_read_only`.

```
error_code: "domain_read_only"
details: BetaDomainReadOnlyErrorDetails
```